What should the model value become when a Claude Haiku 4.5 workload leaves Amazon Bedrock for Claude Platform on AWS? From `bedrock-mantle`, the old value is `anthropic.claude-haiku-4-5`, and dropping `anthropic.` is the whole edit. From `bedrock-runtime`, the old value is `anthropic.claude-haiku-4-5-20251001-v1:0` behind a `us.` or `global.` inference profile prefix, so the profile prefix, the `anthropic.` part and the `-20251001-v1:0` ending all go. Both paths end at `claude-haiku-4-5`.